**Glossary entry: "progress update" on Claude Platform**

The phrase names two different things, and they travel in opposite directions.

**Sense 1: a result that the application sends.** An async tool call on the Claude API keeps running after the application first answers it, and results sent afterward are late results. A late result may carry `"status": "running"`. That running late result is a progress update, and it delivers output to Claude while the work continues:

```json
{
  "type": "tool_result",
  "tool_use_id": "toolu_01",
  "content": "Job 12: 120 of 228 tests done so far. FAILED test_login",
  "status": "running"
}
```

Its `content` states that the work is still running, repeats the job ID, and otherwise holds only output that Claude hasn't received. Every update costs one request and one response from Claude, so output that arrives between requests belongs in a single block. When an update has already delivered the last of the output, a brief final result such as `Job 12 has finished.` closes the call. A `completed` result with no `content` is valid, but Claude might then call `wait` for more output.

**Sense 2: a note that Claude writes.** Where the documentation lists the models and `thinking.display` settings that govern text before tool calls, a progress update is Claude's own note. The application doesn't send it. On some models, text that Claude writes ahead of a tool call, `wait` included, can be returned as a `thinking` block, and at those models' default `thinking.display` the block is empty. This matters in async work: when Claude reports on one call and then uses `wait` for another, the report is text before a tool call and might never arrive as a `text` block.

**Telling them apart.** A `tool_result` block in a `user` message is sense 1. Text that originates in Claude's response is sense 2.